A grant writer named Daniel has a submission due on Friday, and his Claude Pro subscription doesn't renew for another two weeks. He wants a higher plan now and worries that a change would only apply from his next renewal date.

Upgrading from Claude Pro to the Claude Max plan takes effect immediately, so Daniel doesn't wait for the current Pro period to run out. Max is a paid plan for individual consumers with two usage tiers, 5x and 20x.

To make the change, he logs in to his Claude account, selects "Upgrade to Max," chooses the 5x or 20x tier and confirms the upgrade. His usage starts fresh on the Max limits right away.